**Runtime and versions of the assistant-ui Managed Agents quickstart**

The assistant-ui × Claude Managed Agents quickstart runs on Node 22 with Next.js 16 (App Router). `@anthropic-ai/sdk` must be 0.109.0 or later, the first release with `event_deltas` (token previews) and the session event helpers. `@assistant-ui/react` 0.14.27 is the first line with the `defineToolkit` / `Tools` API and the approval gate on `useExternalStoreRuntime`. The copy-in components under `components/` are MIT-licensed by AgentbaseAI Inc. and were generated against that version with:

```bash
npx assistant-ui add ...
```